Cutting off or rotating Claude's API access to Amplitude should not disturb other tools, so Claude Tag's connector gets a key of its own, named so that anyone can tell it belongs to Claude. Generating it takes Amplitude's Manager or Admin role. The value appears a single time, and a misplaced one can't be looked up again and must be replaced by generating another. This key is the secret key that pairs with the project API key in the Amplitude connector.